**Similar tasks first, actual tasks later**

Related use cases are the right trial for an Agent Skill that has just been written: load it into a fresh Claude instance and see how that instance handles similar requests. Improving a Skill that already exists changes the input. Test scenarios give way to the actual tasks that arise in real workflows. In both stages the instance working with the Skill loaded goes by the label Claude B.